Claude Cowork is an Anthropic product that gives Claude access to a user's local files and lets it complete tasks autonomously. Anthropic describes it as providing "agentic capabilities for non-technical knowledge work." One company that uses it is Blank Metal, a 30-person AI-native engineering firm, whose Chief Revenue Officer Elli Rader told Anthropic that Cowork is the team's primary tool.